A report to Anthropic about a Claude API request should contain that request's ID, which arrives in the `request-id` response header. Java developers using the Anthropic Java SDK get at it by making the call through `withRawResponse()`, which yields a `com.anthropic.core.http.HttpResponseFor<Message>` for message creation. On that object, the accessor is `requestId()`, and its result is an `Optional<String>`.

```java
HttpResponseFor<Message> message = client.messages().withRawResponse().create(params);
Optional<String> requestId = message.requestId();
```